**Q: I'm browsing Anthropic's claude-cookbooks repo and found a REFERENCE.md in the brand guidelines skill folder. What's in it?**

That file is `skills/custom_skills/applying-brand-guidelines/REFERENCE.md`, part of the applying-brand-guidelines custom skill. A skill is a package of instructions, executable code and resources that Claude can load for a specific task. The file is a sample brand guidelines reference written for Acme Corporation, a made-up company.

It opens with a quick reference card and then covers color codes, document templates, accessibility standards, file naming conventions and common mistakes. After those come department-specific rules, international date and currency formats, a version history, and contact details for the brand team.